Fifteen percent of the gap between runs, bounded by a 5-second floor and a 9-minute ceiling, is the most that real execution of a Claude Managed Agents scheduled deployment (beta) is shifted. This offset is called jitter, and its purpose is spreading load. For a weekly schedule the 9-minute ceiling is the bound that applies. Jitter is not reflected in `schedule.upcoming_runs_at`, whose timestamps follow the configured cron schedule exactly and serve as a check after the deployment is created.